Establishing the baseline is the first procedure step of the Default Attack Surface Reduction stage in Anthropic's Claude Security plugin for Claude Code. The stage receives no handoff. Claude is told that the target's code is the local checkout named in its starting instructions and that it must fetch no code. It must also record the pin given in those starting instructions, since every reachability claim it makes is relative to that pin.